Mei is building a server that connects Claude to her theater's booking system. Halfway through a reservation, the server sometimes needs a detail that only the customer can supply, and she does not want the whole operation to start again from the beginning.

Elicitation fits this problem. As the Claude changelog describes it, a Model Context Protocol (MCP) server can stop partway through a call, ask the user for input, and then pick up where it left off. The request takes one of two shapes: the server shows a form or sends a link. For Mei, that means the reservation call pauses, the customer supplies what is missing, and the same call continues. The changelog announced elicitation as generally available in Claude and Claude Code on Pro, Max, and Ultra plans, with servers that support it.